Dana, a backend developer, opens Claude Code on her company laptop and finds that her prompts are refused. IT long ago set the machine up for a cloud provider with a key helper, and she also has a saved claude.ai login.

When server-managed settings (configured in the claude.ai console on Team and Enterprise plans) are the selected source, an `apiKeyHelper` in the machine's managed settings file or MDM policy isn't in effect. Claude Code v2.1.314 or later then refuses prompts in a session that would use a saved claude.ai login, provided both conditions hold:

1. The file or policy turns on a cloud provider, or any source sets an API address other than Anthropic's.
2. The server-managed settings set no helper and don't name Anthropic's API address.

Dana can run `/status` to see the active managed source and ask her administrator to reconcile the two policies.